Manual cleanup of Claude Code's application data in `~/.claude/` is allowed, with limits. Leave the state files alone: login credentials in `.credentials.json`, subagent memory in `agent-memory/`, and background session state in `jobs/` and `daemon/`. Your account details, preferences, and installed plugins also need to stay, and three paths hold them. Do not delete `~/.claude.json`, `~/.claude/settings.json`, or the `~/.claude/plugins/` directory.